Sending only `instructions` for a Slack channel that was set up earlier overwrites its stored instructions and leaves its other settings unchanged. For a channel not yet set up, the same Python call performs the setup. The returned object exposes the channel's API ID as `channel.id`:

```python
client = anthropic.Anthropic()
channel = client.beta.organization.claude_tag.slack_channels.create(
    slack={"workspace_id": "T01ABCD2EFG", "channel_id": "C05HJKL6MNP"},
    settings={"instructions": "Keep answers brief."},
)
print(channel.id)
```

This method is `slack_channels.create` in the Claude Tag API, the beta that Claude Enterprise organizations use to configure Claude in Slack.